**Who should my bulk member script skip?**

*Planning to loop over everyone in our Claude Enterprise org and update or delete accounts via the Admin API. Anyone untouchable?*

Skip the members who hold an administrative role, since the Admin API can neither modify nor remove them. There are three such roles: `owner` (an organization owner), `membership_admin` (a member who can manage the organization's members) and `primary_owner` (exactly one exists). They are assigned in claude.ai organization settings. With the Python SDK, filter them out first:

```python
client = anthropic.Anthropic()

ADMIN_ROLES = {"owner", "membership_admin", "primary_owner"}
editable = [
    user
    for user in client.organization.users.list(limit=20)
    if user.role not in ADMIN_ROLES
]
```